Get Tunnel Certificate, in the research-preview Claude Tunnels API, answers a successful request with a 200 response holding seven fields: `id`, `archived_at`, `created_at`, `expires_at`, `fingerprint`, `tunnel_id` and `type`. The `type` value is `"tunnel_certificate"`, and the three `_at` fields are timestamps.

```json
{
  "id": "id",
  "archived_at": "2019-12-27T18:11:19.117Z",
  "created_at": "2019-12-27T18:11:19.117Z",
  "expires_at": "2019-12-27T18:11:19.117Z",
  "fingerprint": "fingerprint",
  "tunnel_id": "tunnel_id",
  "type": "tunnel_certificate"
}
```

The request requires `anthropic-beta: mcp-tunnels-2026-06-22`, and the API may change without a deprecation period.